**"No groups" and "groups unknown" are separate cases in Inference hooks**

Code that turns a missing value into an empty array erases a distinction that Inference hooks (Claude Enterprise only) draw on purpose. A connection test, many Claude Tag requests, and any other request with a null `actor.id` come without group information, and so do requests where Anthropic can't look the groups up. The allow or deny server should branch to a default policy whenever `actor.groups` is null or absent:

```python
groups = frame["actor"].get("groups")  # frame: parsed request body
if groups is None:
    ...  # unknown: apply the default policy
elif not groups:
    ...  # the user is in no groups
```